**What a Claude Cowork audit-prep prompt needs**

Claude Cowork, used in the Claude desktop app for compliance audit preparation, needs the audit scope or control framework in the prompt so that Claude can categorize the documents against it. With that information, Claude categorizes everything in the folder, renames the files to match the categories, and flags gaps in the documentation. The user can move on to something else while this work is done.